# Comparing `reg-gap-analysis` and `policy-monitor`

The AI Governance plugin (`ai-governance-legal`) in Anthropic's claude-for-legal repository has two tools for keeping a team's AI policy current. Its README describes them as "Different tools for different directions of change." One deals with change arriving from outside the organization, and the other with change that builds up inside it.

| | `reg-gap-analysis` (the gap check) | `policy-monitor` |
|---|---|---|
| Direction of change | Incoming regulations | Internal practice drift |
| What it compares | A new regulation or guidance against current policy and practice | The AI governance policy against the team's practice |
| What it produces | A remediation plan | Proposed policy updates |
| How it runs | Manually, pointed at a document | As a weekly sweep or a direct query |

Drift here means a growing distance between what the policy says and what the team does. The `policy-monitor` agent watches for it and proposes updates. Its sweep works only when an outputs folder has been configured, which is done during setup. Direct-query mode, used for a proposed new practice, has no such requirement.

The gap check has a different limit. It is manual: a user has to point it at a regulation or a guidance document. For automated monitoring, the README says to pair it with the `regulatory-legal` plugin, if that plugin is installed.

The team's practice profile, stored at `~/.claude/plugins/config/claude-for-legal/ai-governance-legal/CLAUDE.md`, changes over time as well. It is not a static file, and it improves with use, because skills report when an output relied on a default that should be tuned. A user can re-run setup, edit the file directly, or tell a skill to record a new position.